# Comparison: What a Morning Plant Pulse Run May and May Not Claim

The `morning-plant-pulse` skill in Anthropic's Claude for Manufacturing plugin produces an overnight plant report and publishes it to a per-site dashboard, the Operations Command Center. The skill sets limits on what Claude tells the user about that work.

| Topic | Acceptable | Ruled out |
|---|---|---|
| Timing | Describing the run as overnight | Telling a user the report has been scheduled |
| Scheduled sessions | Falling back when the publishing tools are absent | Claiming that a scheduled run published |
| The Open work page | Saying it was saved when `saved` returned ok in this run | Saying it was saved on any other basis |
| A failed publish | "The dashboard was not updated: [reason]." | Stalling the run |

The timing row follows from a division of labour. The plugin does not schedule itself. It provides a run that is safe to execute unattended, while the trigger comes from the host.

The second row reflects an admitted unknown. The skill states that it is unverified whether an unattended, scheduled session can publish. For that reason every run checks afresh for the `Artifact` and `ArtifactData` tools.

Row three concerns the `## Dashboards` line, which records the dashboard's URL on the Open work page. That line is written without an approval gate, meaning a pause for consent, on the same grounds as the publish itself: the dashboard goes to the user's own artifact store, not to M365 or any system of record, and it is private until the user shares it.

The final row governs how a run ends. Success closes with the dashboard line and its URL. When publishing fails or the tools are missing, the run closes with the page in the conversation, the placement line "save it over yesterday's", and the not-updated statement with its reason.